**Q: Our #payments channel has its own Claude Tag model and guest policy. Why didn't a channel spun off from it pick those up?**

A channel started from another channel is what Claude Tag calls a code channel, and the original is its parent. The parent passes down just two settings: the instructions and the environment (`environment_id`). The model, guest policy and other settings skip it.

Even that partial inheritance has a condition. The parent counts as a level between the code channel and the workspace only while it's a public channel in the same workspace. If you want the spun-off channel to use the #payments model, set `model` on that channel directly. The Claude Tag API is in beta and is available to Claude Enterprise organizations only.